An engineer at a freight-tracking startup reaches Claude through Claude Platform on AWS and wants the agent's scripts to execute on the company's own servers. She is about to start the process that runs those scripts and needs to know which credential to hand it.

Her setup is a self-hosted sandbox in Claude Managed Agents, available in beta on Claude Platform on AWS, and the process is the environment worker, which claims queued sessions and runs tool calls locally. On this platform the worker has two ways to authenticate: AWS IAM with SigV4, or an API key that she generates in the AWS Console. An environment key from the Claude Console is not an option, because those keys don't work on Claude Platform on AWS.